Typing "@" followed by a resource name in the CLI application of the Claude Academy course "Introduction to Model Context Protocol" opens an autocomplete list. The list shows the available MCP resources, which are pieces of information the MCP server exposes for direct inclusion in prompts. The user picks one of them with the arrow keys and space. Once resource reading is implemented in the client, this is how to test resource access.